Before signing a year-long supply agreement, Tomasz, who manages a furniture workshop, wants to know which clauses could hurt him. He would like a first read right away, and a human lawyer's view if something worries him.

The Rocket Lawyer plugin for Claude supports both steps, according to its marketplace listing. First, Tomasz can upload the contract and ask Claude to flag anything that looks risky. Second, if he wants a second opinion from an attorney, Claude can escalate straight to "that same attorney," meaning the Rocket Lawyer attorney in his jurisdiction that a user is matched with after describing a legal matter to Claude. The escalation depends on the user wanting it; the review of the uploaded contract comes from Claude, and the second opinion comes from the attorney. The plugin requires a Rocket Lawyer account, which is free to start.